**Refactoring log: stop rewriting the system prompt on every mode change**

*Before.* A Python support bot on the Claude API offered a short-answers toggle. Flipping it concatenated a sentence onto the top-level `system` text. Prompt caching is a prefix match, where a changed byte invalidates everything after it, so each toggle disturbed the cached prefix.

*Change.* The instruction moved into a mid-conversation system message, which is a `{"role": "system", ...}` entry appended to `messages`. This mechanism is meant for operator instructions that arrive after a conversation has begun, including mode switches and injected state. It leaves the cached prefix intact and still speaks with operator authority.

*After.* `STABLE_SYSTEM` holds the fixed prompt, marked for caching, and `history` holds the earlier turns:

```python
response = client.messages.create(
    model=MODEL_ID,
    max_tokens=16000,
    system=[{"type": "text", "text": STABLE_SYSTEM, "cache_control": {"type": "ephemeral"}}],
    messages=history + [
        {"role": "user", "content": user_message},
        {"role": "system", "content": "Terse mode enabled - keep responses under 40 words."},
    ],
)
```

The new entry comes directly after the user turn and closes the list. The first position in `messages` is not permitted for it.

*What stayed the same.* The method is still the regular `client.messages.create` of the Anthropic Python SDK. No beta header had to be added.

*What to verify before deploying.* Only some models accept the `system` role in `messages`, and `MODEL_ID` must be one of them. With any other model the request fails with status 400 and the text `role 'system' is not supported on this model`. That message identifies the chosen model as the cause.